Priya maintains a spreadsheet that tracks proposed changes to the Model Context Protocol (MCP) for her platform team. Her column for progress holds improvised labels such as "in progress," "done" and "dead," and colleagues keep asking what each one means.

MCP already has an official vocabulary for this. Major changes to the protocol are proposed through Specification Enhancement Proposals (SEPs), and each SEP carries one of eight statuses: Draft, In-Review, Accepted, Final, Rejected, Withdrawn, Superseded or Dormant.

Priya can replace her free-text column with a dropdown holding exactly those eight values and copy each proposal's status from the SEP index. Her vague "dead" label then splits into more precise ones: Rejected (by the Core Maintainers), Withdrawn (by the author), Superseded (by a newer SEP) and Dormant (no sponsor, closed after 6 months).